The office manager at a small veterinary practice already pays an outside company, Answering Service Care, to take messages. She has started using Claude for everyday admin work and wonders whether there is an add-on that connects the two, and if so, whether it comes from the company she already deals with or from some unrelated developer.

There is one. The Claude plugin marketplace on claude.com lists a plugin called Answering Service Care, and the listing states that it is made by Answering Service Care, the company of the same name. She can find the entry at https://claude.com/marketplace/plugins/answering-service-care. The page names the maker under "Made by" and includes a "View source" link for the plugin source, so she can confirm who published it before deciding whether to use it.